**We're pinned to `claude-opus-4-5-20251101`. Do we have to upgrade to a newer model before using batch processing?**

No upgrade is needed. All active Claude models support the Message Batches API, and `claude-opus-4-5-20251101` is on the supported list, as is `claude-haiku-4-5-20251001`. Newer models work too, including Claude Fable 5.2, Claude Mythos 5.2, Claude Opus 5.6, Claude Sonnet 5.6 and Claude Haiku 5.5. The feature, which processes Messages requests asynchronously at 50 percent lower cost, has stable status on three platforms: the Claude API, Claude Platform on AWS, and Claude Models on Google Cloud (Anthropic managed).